At a game studio, the service that screens employee requests to Claude crashes whenever an administrator runs a connection test. The developer's quick patch converts any missing group list to `[]`.

That patch misreads the Inference hooks protocol, in which Anthropic sends governed requests from a Claude Enterprise organization to its AI security server for an allow or deny verdict. A null or absent `actor.groups` means the user's groups aren't known, whereas an empty list means the user has none. The unknown case occurs on every request whose `actor.id` is null, such as a connection test and many requests from Claude Tag. It also occurs when Anthropic can't look up the groups. The server needs a default policy for it, kept on its own branch, as in this Python sketch:

```python
def membership(frame):
    groups = frame["actor"].get("groups")
    if groups is None:
        return None  # unknown: apply the default policy
    return [g["name"] for g in groups]
```